An incomplete tool call is fixed by repeating the Claude Messages API request with a larger token budget, such as 4096, and unchanged `messages` and `tools`. When to repeat depends on the tools. Strict tools can drop the unfinished call from the response, so any `max_tokens` stop justifies the retry. Otherwise, the Python SDK code looks at the final block:

```python
last_block = response.content[-1]
if response.stop_reason == "max_tokens" and last_block.type == "tool_use":
    response = client.messages.create(
        model="claude-opus-5-6", max_tokens=4096, messages=messages, tools=tools
    )
```

Requests using the beta Resumable Messages feature follow its guidance instead.